After refactoring the code that builds conversation histories, a developer may want any batched Claude request with a broken history to fail outright. Silence is the default in Message Batches: a thinking block whose preceding content changed gets dropped, or on some models can be let through, with no 400 error. To turn that case into an item that resolves as `errored`, set `prefix_mismatch_behavior` to `"error"`, a beta option under the `thinking-binding-controls-2026-08-01` header. Place it in the `params.thinking` of each item that should fail this way:

```json
"block_binding": {"prefix_mismatch_behavior": "error"}
```